**Q: I assumed the ui-reviewer subagent in the claude-code-setup recommendations was for finding slow spots in the frontend. Is that what it does?**

No. In the claude-automation-recommender skill of the claude-code-setup plugin, ui-reviewer is recommended for frontend-heavy codebases and its job is accessibility review. Bottleneck detection belongs to a different subagent, performance-analyzer, which the skill recommends when code is performance critical. The same table has an entry for projects that need more tests: test-writer, which handles test generation. A subagent here means a specialized reviewer or analyzer that runs in parallel, so for a slow frontend the matching recommendation is performance-analyzer, while ui-reviewer addresses accessibility.